**Consistency across an application's `search_result` blocks**

`search_result` blocks deliver your own citable content to the Claude API, and an application that sends many of them should keep them uniform. That means three things: one format for `source` values throughout the application, titles that accurately reflect the content beneath them, and consistent formatting. Since each citation carries the source and title exactly as provided, whatever the application sends in those fields is what comes back in the citation.